After watching a colleague join two tables on the wrong field, a database administrator at a retailer decides to document the fields and how the tables connect. The domain template in the data-context-extractor skill of Anthropic's Data Analyst plugin has places for both. Each table entry carries a column table headed Column, Type, Description and Notes, and the Notes cell holds a gotcha, some context or the word Nullable. Below it come the links and, if applicable, nested or struct fields:

```markdown
**Relationships**:
- Joins to `[OTHER_TABLE]` on `[JOIN_KEY]`
- Parent of `[CHILD_TABLE]` via `[FOREIGN_KEY]`

**Nested/Struct Fields** (if applicable):
- `[struct_name].[field_1]`: [DESCRIPTION]
```

The administrator writes the correct join key on the first line and any parent-child link, with its foreign key, on the second.